Writing the last branch of a work-item handler, Fatima looks through the incoming answers for the user's first choice and finds only the latest one. She wonders whether to ask the first question again.

She doesn't need to. In the Azure DevOps example of Model Context Protocol SEP-2322 (Multi Round-Trip Requests, Final, created 2026-02-03), the final round draws on two places. The server decodes `requestState`, the string it issued earlier and the client echoed back, to recover the resolution. It reads `inputResponses`, the client's newest answers, to get the duplicate work item ID. With all required fields present, it completes the `update_work_item` call:

```json
{
  "jsonrpc": "2.0",
  "id": 3,
  "result": {
    "resultType": "complete",
    "content": [
      {
        "type": "text",
        "text": "Bug #4522 resolved as Duplicate of Bug #4301. State set to Resolved and duplicate link created."
      }
    ],
    "isError": false
  }
}
```

The SEP preserves the design as accepted; authoritative requirements live in the current MCP specification.